**Q: Does the order of directory groups in Claude for Government matter, or is it just cosmetic?**

It matters. After your identity provider pushes groups over SCIM (the protocol that syncs users and groups from your directory), they show up on the tenant's Identity and access page along with their member counts. The order a tenant administrator arranges there sets the priority for group-level configuration on the Config page and for seat-tier mappings.

Take care when you reorder the list. If a member belongs to more than one group that is mapped to a seat tier in their organization, reordering can change that member's seat tier, and the change doesn't wait for the next directory sync.